**Asking Claude to wait for the main branch to build**

Sofia, a web developer, wants Claude Code to act when the main branch finishes building. She has searched her configuration for somewhere to register that trigger.

With MCP events, she sets it up in conversation. MCP events are a public beta in Claude Code v2.1.345 or later, where Claude subscribes to an event offered by a connected MCP (Model Context Protocol) server. Once her setup meets the requirements and she has started Claude Code with `CLAUDE_CODE_EXPERIMENTAL_MCP_EVENTS=1`, three steps remain:

1. Ask Claude which MCP events it can subscribe to.
2. Name one, for example:

```
Subscribe to build.finished for the main branch
```

3. Approve the permission prompt.

Sofia should do this only for a server she trusts, since Claude can act on an event with her current permissions while she's away.